**Before extending my scVI model with scArches, how do I keep a snapshot of the original embedding?**

The model surgery workflow in the scArches guide of the scvi-tools skill (Anthropic's bio-research plugin, anthropics/knowledge-work-plugins) does this in its first step. It loads the saved reference model, pulls the reference AnnData off the model object, and stores the latent representation, meaning the embedding of each cell, under a separate key:

```python
reference_model = scvi.model.SCVI.load("reference_model/")

adata_ref = reference_model.adata
adata_ref.obsm["X_scVI_before"] = reference_model.get_latent_representation()
```

The reference cells come from `reference_model.adata`, so no separate file is read for them in this step. The key `X_scVI_before` holds the representation as it stood before surgery, which is the step of extending the reference model with new data.